When a batch mixes verified addresses with inferred (pattern-guessed) ones, the outreach-composer skill in Anthropic's Small Business plugin tells Claude to flag the count, recommend confirming them, explain the risk and offer a choice:

```
⚠ 3 of 12 contacts are inferred, not verified. Recommend confirming those
first — bounces at volume hurt your sending domain for months, including your
customer mail.

Approve all 12, or just the 9 verified?
```

The skill's reason is that the owner cannot be expected to know the risk and should be given the real choice.